All of a workspace's matching rate-limit entries arrive in a single response, with `next_page` equal to `null`, as long as the request names no page size. That is how the Claude API's beta List Workspace Rate Limits endpoint, `GET /v1/organizations/workspaces/{workspace_id}/rate_limits`, behaves. A caller who prefers smaller pages can ask for a maximum of anywhere from 1 to 1000 items per page by sending the optional query parameter `limit`.